The address relay.desktopsteward.com appears in the Claude marketplace as the host that one plugin's connector connects to. That plugin lets Claude work with a user's files through a free app on the user's computer. Its listing shows the connector under the same name as the plugin and the app, Desktop Steward, with the note "Connects to relay.desktopsteward.com."